**`MessageAccumulator`: `create()`, `accumulate()` and `message()`**

`MessageAccumulator` has three steps in the Anthropic Java SDK. `MessageAccumulator.create()` makes an instance, `accumulate(event)` records each streamed event while it is processed, and `message()` yields the result once the stream is over. That result is a `Message` similar to the one the non-streaming Claude API would have returned. Import it from `com.anthropic.helpers`.

```java
import com.anthropic.helpers.MessageAccumulator;

MessageAccumulator messageAccumulator = MessageAccumulator.create();

try (StreamResponse<RawMessageStreamEvent> streamResponse = client.messages().createStreaming(params)) {
    streamResponse.stream().forEach(event -> messageAccumulator.accumulate(event));
}

Message message = messageAccumulator.message();
```